**A colleague tries to link before launch and gets refused**

Suppose an app built on the Claude Platform OAuth linked billing beta hasn't been published yet, and a colleague volunteers to try the linking flow. They click the button that sends them back to the app, and the redirect holds `access_denied`. One cause to check lies in the app's own setup. Publishing the app removes it, and so does the smaller step of adding the colleague to the app's **Test users** list.